**A failed credit token doesn't break a Claude fallback retry**

After a response with `stop_reason: "refusal"`, the retry can carry a credit token taken from that refusal. The token itself might fail, yet the retry isn't failed on that account. The reason is how the token is submitted: the client-side refusal fallback middleware, a beta feature of the Claude SDKs, sends it with `mode` set to `"best_effort"`.